**Q: Upgraded the Anthropic Java SDK to 2.59.0 and `BetaSkill` won't resolve. Was it removed?**

It was renamed. In the SDK releases of August 27, 2026, the beta Messages type `BetaSkill`, which is the container Skill reference, became `BetaContainerSkill`. Update your imports and type references to the new name.

Review your cleanup code during the same upgrade. Those releases also changed `client.beta.skills.delete()`, which began deleting a Skill together with all of its versions, so call it only when you want every version gone.

Both changes came in Python SDK 1.2.0, TypeScript SDK 0.122.0, Go SDK 1.68.0, Java SDK 2.59.0, Ruby SDK 1.67.0, and C# SDK 12.44.0.